**Q: I'm new to this. Our company is in Anthropic's Cyber Verification Program and we want to use it on Google Cloud. Is there something to switch on at Google's end?**

Yes, there are two steps on Google Cloud's Agent Platform. First, your organization accepts the Advanced AI Safety Addendum. Then you enable advanced AI capabilities and data sharing for each model and each location you use, so a team using a model in two locations enables both settings in both locations. Google publishes its own enrollment steps for this.

These steps come on top of the usual Cyber Verification Program (CVP) requirement for cloud providers: linking your Google Cloud project in the Verification Portal, which requires an Anthropic account.